**Q: Can I automate registering my KMS key with Claude Platform, or is it clicks only?**

You can automate it. On Claude Platform, the Claude side of setting up a customer-managed encryption key (CMEK), meaning adding your AWS KMS key and attaching it to a workspace, can be scripted with the Admin API. The Claude Console flow on the Data retention page is the manual way to do the same job. You still create the key and its key policy in AWS beforehand, through the AWS Console or the AWS CLI, and you need the key ARN from that step. Keep in mind that attaching a key to a workspace is permanent, since the key can't later be removed or replaced.